Lena leads a team building an AI assistant that connects to third-party Model Context Protocol (MCP) servers. Some of those servers want to show their own HTML screens, and a colleague suggests inserting that HTML straight into the assistant's page to save effort.

MCP Apps, the optional MCP extension that lets servers deliver interactive interfaces to host applications, does not allow that shortcut. Its security model in SEP-1865 (created 2025-11-21) makes iframe sandboxing mandatory and makes communication between the UI and the host auditable.

For Lena's host, this means each server-supplied UI goes into a sandboxed iframe, and the UI talks to the host through standard MCP JSON-RPC messages. Because SEP-1865 preserves the design as accepted and omits later protocol changes, her team should confirm the requirements in the current MCP specification and its changelog.